Advertisers who want their LinkedIn Ads in Campaign Manager audited across B2B pipeline, objectives, targeting, creative and Lead Gen Forms, along with the Insight Tag, Conversions API and attribution, and spending and testing areas such as budgets and experiments, can find a plugin for that work in the Claude marketplace. Automations.app makes it, and it is named LinkedIn Ads Optimizer – Automations.app.